**We've built on Zoom's APIs before but never embedded anything. If we want Contact Center inside our product now and meetings later, a General App covers both, yes?**

Yes, with a different SDK embed for each. The decision guide in the App Types reference of the partner-built Zoom plugin for Claude pairs a General App, the modular Zoom Marketplace app type, with the embed that matches the product. Embedding Contact Center calls for a General App plus the Contact Center SDK embed. Embedding Zoom meetings calls for a General App plus the Meeting SDK embed. Should you want Phone too, the recommendation is a General App plus the Phone SDK embed.